**Q: We run several worker processes. If a shopper's next request lands on a different one, does a commerce-agents reference agent forget which products it has already seen?**

It doesn't. In anthropics/commerce-agents, provenance (the record of ids the session has seen, used to gate writes) lives on the session state, `ShoppingSessionState` or `MerchantSessionState`. It is saved with the session when the request or turn ends, by `SessionStore` in `examples/demo_common/sessions.py`, as a versioned state document beside the transcript. A request on another process loads it from there.

The record is bounded, though. Each provenance map keeps its newest `PROVENANCE_CAP` records (`remember` in `commerce_common/types.py`), and an id that has been dropped needs a fresh read.